Chunking text, working with text embeddings, BM25 lexical search, reranking results and contextual retrieval all appear as lessons in Claude with Amazon Bedrock on Claude Academy. Alongside them, one lesson lays out the full RAG flow, another implements it, and a third covers a multi-search RAG pipeline. RAG stands for Retrieval Augmented Generation, and "Retrieval Augmented Generation" is the title of the section that holds this material.